**Which Claude product fits which kind of legal work?**

Anthropic's May 15, 2026 article, "Deploying Claude across the legal industry," pairs four products with four kinds of work. Chat is for chat and research. Claude Cowork is for matter-level work that spans files and apps. Claude for Microsoft 365 covers the hours lawyers spend in Word, Excel, PowerPoint, and Outlook. Claude Platform is for building and deploying custom legal applications. By that mapping, a lawyer researching a question would use Chat, one editing a document in Word would use Claude for Microsoft 365, and a team building its own legal application would use Claude Platform. Anthropic said most legal teams were running more than one of these products.